**All I have is Slack's channel ID, something like `C05HJKL6MNP`. How do I read that channel in the Claude Tag API, and what if it doesn't turn up?**

Reading a channel takes its `slch_` ID, for example `slch_011CZkZmRt4vNq8sHbYw2KdX`, which differs from Slack's own channel ID. Get the `slch_` ID through a lookup by Slack ID. If your organization runs a Slack Enterprise Grid, also try the lookup with the Grid's ID, since channels can be stored under it.

When the lookups find nothing, read the channel's workspace with inherited values instead (`include_inherited` set to `true`). A channel that isn't set up stores no settings of its own and follows its workspace. The Claude Tag API is in beta and restricted to Claude Enterprise organizations.